**Getting the branch name on screen without writing code**

Marcus, a technical writer, keeps committing edits to the wrong branch. He has been running a git command in a second terminal to check, and he doesn't know JavaScript well enough to customize Claude Code himself.

He can have Claude write a mod, a Claude Code plugin whose code runs when events happen. In an interactive Claude Code session on v2.1.287 or later, he describes it in his own words:

```text
make a mod that shows the current git branch above the prompt
```

Claude writes the mod using `plugin-authoring`, a skill built into Claude Code. Claude can load that skill when Marcus asks for a mod. He can also load it himself by running this at the Claude Code prompt:

```text
/plugin-authoring
```